**Post-incident note: one uncited search result among several**

*Background.* A support assistant built on the Claude Messages API with `claude-opus-5-6` sent `search_result` blocks, which are content blocks holding the team's own articles with a `source` and `title` that Claude can cite. Two code paths built these blocks: one for help articles and a newer one for release FAQs.

*What happened.* Requests that included both kinds of result returned an error. The help-article path set `citations.enabled` to `true`. The FAQ path left the `citations` field out.

*Cause.* A search result without a `citations` setting has citations turned off, since disabled is the default. The request therefore held some enabled results and some disabled ones. The API treats the setting as all-or-nothing: every search result in a request is enabled, or every one is disabled, and a mixture is an error.

*Why switching everything off was rejected.* The team planned to enable the web search tool in the same requests. With that tool present, each `search_result` block must have citations enabled, so uniformly disabled results would no longer be allowed.

*Fix.* Both paths now emit the same shape:

```json
{
  "type": "search_result",
  "source": "https://docs.company.com/faq",
  "title": "Release FAQ",
  "content": [{ "type": "text", "text": "..." }],
  "citations": { "enabled": true },
  "cache_control": { "type": "ephemeral" }
}
```

With `enabled` set to `true`, `claude-opus-5-6` attaches citation references to the response text blocks that draw on the result.

*Follow-up.* The `cache_control` line was added in the same change. It sits on the block beside `citations` and caches the result for reuse, which lowers cost and latency on repeated requests. Prompt caching's own requirements still apply, including its minimum cacheable lengths.